**UserPromptSubmit hooks and Code Mode script output**

UserPromptSubmit hooks stopped running on the output of Code Mode scripts in Claude Code 2.1.328, released November 19, 2026. Code Mode is the Claude Code feature in which scripts make tool calls. The change covered managed UserPromptSubmit hooks as well as other ones. The replacement for redacting a script's output is a PostToolUse hook with `updatedToolOutput`.